**Q: Got an `AudioRawData*` in my Zoom Video SDK callback. How do I read the audio out of it?**

Use three getters. The Linux Video SDK session-join example in the Zoom plugin (anthropics/knowledge-work-plugins) reads the buffer with `GetBuffer()` into a `char*`, its length with `GetBufferLen()` into an `unsigned int`, and the sample rate with `GetSampleRate()`, also into an `unsigned int`. The calls appear in `onMixedAudioRawDataReceived`, the callback for mixed audio from all participants. They are commented out there, so the example does nothing with the audio as written.

```cpp
void BotDelegate::onMixedAudioRawDataReceived(AudioRawData* data_) {
    // Process mixed audio (all participants)
    // char* buffer = data_->GetBuffer();
    // unsigned int len = data_->GetBufferLen();
    // unsigned int sampleRate = data_->GetSampleRate();
}
```